Kwame, a university student in Accra, uses Claude without paying. A classmate told him that having Claude look things up on the internet was reserved for paying customers in America, and he wants to know whether that still holds.

The classmate's information is out of date. It matches the March 20, 2025 launch of Claude's web search, when the feature was a preview for paid users in the United States. In an update dated May 27, 2025, Anthropic announced: "Web search is now available globally on all Claude plans." That update removed both launch limits, the one on country and the one on plan. As of that date, a free-plan user outside the United States, like Kwame, was covered.